Late on a Friday, Marcus tells Claude Code in plain words to run his team's release routine, which the team invokes as `/release`. Claude doesn't run it, and a message of this form appears with `release` as the name:

```
Claude couldn't run /<name>. It runs only when you type it at the prompt.
```

The routine is a Claude Code skill, and the message concerns who may invoke it. This skill can be started only by the user typing it, and Claude can't invoke it on the user's behalf. Rewording the request won't change that, because any such request still has Claude doing the invoking. To get the routine going, Marcus types `/release` at the Claude Code prompt himself.